**Q: Does Claude Code only read my CLAUDE.md when it decides it needs it? I assumed it was a file it opens now and then.**

It doesn't wait. CLAUDE.md is Claude Code's persistent context file for project conventions and "always do X" rules, and it loads at session start. That covers the managed, user, and project levels. Once loaded, that content stays in every request for the session, so you pay its context cost on every request. A rule like "Use pnpm, not npm" is in front of Claude all the time, which is the point of putting it there. Material that Claude needs only occasionally fits better in a skill, whose full content loads on demand.